**Q: I'm new to sending pictures to Claude. Does Anthropic have a hands-on guide for getting better answers about images?**

Yes. The Claude Cookbook has a Python notebook titled "Best practices for using vision with Claude", written by Alex Albert and published on May 8, 2024. Its code uses the Anthropic Python SDK with the model `claude-opus-5-5`. Among the techniques it covers:

- **Role assignment with step-by-step thinking:** give Claude an expert role and have it reason before answering. The notebook uses this to correct a miscount of dogs in a photo.
- **Visual prompting:** write the question, or highlight a region, inside the image itself.
- **Few-shot examples:** show solved image questions before the real one. The notebook warns that this doesn't always work with images, but it is worth trying.